**Q: When streamed tool JSON is garbage, can't I tell Claude so with an error `tool_result` and let it try again?**

Not when the Python SDK raised `ValueError`. That exception fires before the `tool_use` block completes, which leaves no `tool_use_id` for a `tool_result` to reference. Send the same turn again with `messages` untouched, and bound the attempts: count each failure, re-raise when the count passes 2, and zero it once a turn streams cleanly, so that the cap covers consecutive failures of one turn.

```python
json_retries = 0
while True:
    try:
        with client.messages.stream(model="claude-opus-5-6", max_tokens=64000,
                                    tools=tools, messages=messages) as stream:
            for event in stream:
                pass
            response = stream.get_final_message()
        json_retries = 0
    except ValueError:
        json_retries += 1
        if json_retries > 2:
            raise
        continue
    break  # stop_reason handling goes here
```